Ask a tester for the exact address on their Claude account rather than a variant of it. If the account is `name@example.com`, typing `Name@Example.com` is fine, since upper and lower case are treated alike. Typing `name+test@example.com` names a different address and won't match. This exact-match rule governs the **Test users** list of a Linked billing app on Claude Platform, where Linked billing is in beta.